**What Claude sees: context and memory in Claude Code 2.1.72 to 2.1.75**

Several Claude Code releases adjusted what reaches Claude during a session and how much room there is for it.

Capacity changed in version 2.1.75. Users on Max, Team and Enterprise plans received a 1M context window for Opus 4.6 by default, where earlier they had needed extra usage to get it. For seeing how context is spent, version 2.1.74 had extended the `/context` command with suggestions a user can act on. The command points out tools that are heavy on context, memory bloat and capacity warnings, and it offers specific tips for optimization.

Memory files changed in two steps. Version 2.1.74 introduced `autoMemoryDirectory`, a setting that selects a custom directory for storing auto-memory. Version 2.1.75 added last-modified timestamps to memory files, which help Claude reason about whether a memory is fresh or stale.

The CLAUDE.md file can reach Claude in two ways, and from version 2.1.72 they differ. When the file is auto-injected, its HTML comments, written `<!-- ... -->`, are hidden from Claude. When the file is read with the Read tool, those comments remain visible.

Output style was also settled differently. Version 2.1.73 fixed the output style at the start of a session, with better prompt caching as the reason. The `/output-style` command was deprecated in that release, and `/config` took its place.